The `build-mcp-server` skill in Anthropic's mcp-server-dev plugin sorts Model Context Protocol (MCP) deployments by audience. For just the developer or their team, on their own machines, local stdio is acceptable and is the easiest to prototype. For anyone who installs the server, remote HTTP is strongly preferred, with MCPB (a local server packaged with its runtime) as the choice if it must be local. For users of Claude desktop who want UI widgets, the skill points to an MCP app, which can be remote or MCPB.